**Standard download sites only**, a value of **Which sites to allow** on individual Claude plans, is called **Package managers only** under **Domain allowlist** on Team and Enterprise plans. With it selected, shell commands in a Cowork task can reach common package registries and `github.com`. They also keep access to `anthropic.com` and `claude.com` hosts and to the domains under **Add a website** or **Additional allowed domains**. At this level, `github.com`, `registry.npmjs.org`, `registry.yarnpkg.com` and `crates.io` are download-only.